# Index of identifiers: strings worth searching for in a Claude integration

Each entry is text that may appear in code calling Claude Platform, with what was announced about it in late 2026.

**`speed: "fast"`.** This setting requests fast mode. On October 30, 2026, fast mode for Claude Opus 4.8 was deprecated, with removal set for November 30, 2026. After removal, a request containing these fields would return an error:

```json
{"model": "claude-opus-4-8", "speed": "fast"}
```

Migrating to Claude Opus 5.5 was the stated way to keep fast mode.

**`computer_20251124`.** The November 9, 2026 notes told developers leaving Claude Fable 5.1 for Claude Fable 5.2 or Claude Mythos 5.2 to adopt the computer use toolset, since this earlier tool returned a 400 error except on Amazon Bedrock. The companion step was to check, before switching, for code that changes `system`, `tools`, or earlier messages, because of the prefix check.

**`temperature`, `top_p`, `top_k`.** As of November 3, 2026, text from Claude Mythos 5, Claude Opus 4.7, and Claude Sonnet 4.6 carried Anthropic's text watermark on the platforms listed in "How Claude marks AI-generated content". On Claude Sonnet 4.6, a non-default value for any of the three meant the text might lack it.

**`message-threads-2026-08-12`.** This beta header enabled message threads on November 2, 2026. The Messages API held the conversation, and later requests sent only new messages, which reduced request size and time to first token. A thread expired 5 minutes after its last request and was deleted no more than 1 hour after last use.

**`/v1/compliance/organizations/{organization_id}/security_posture`.** A `GET` here returned current Security posture results, in beta for Claude Enterprise organizations from November 5, 2026. The Compliance API's Activity Feed separately recorded changes to attestations on the Security posture page in claude.ai Organization settings.